**Q: I already built a schedule with the study-plan skill in the law-student plugin. Will the bar question skill actually follow it?**

Yes. The bar-prep-questions skill in the law-student plugin of Anthropic's claude-for-legal repository loads the plan file if it exists:

```
~/.claude/plugins/config/claude-for-legal/law-student/study-plan.yaml
```

That file is written by the `study-plan` skill. If the plan has a session scheduled for today, or specifies weak subjects to weight, bar-prep-questions is told to honor it. The plan is loaded in addition to your profile in the plugin's `CLAUDE.md`, which supplies your jurisdiction, exam format, weak subjects and prep course. Loading the plan is conditional on the file being there.